Raj leads a small mobile team whose Claude Code plugin has grown four kinds of pieces: an analysis script, a reviewing agent, a skill for coding rules, and a report layout. Developers use them one at a time, and he wants a single command that uses them all on one file.

The "Multi-Component Workflow" example in the command-development skill of the plugin-dev plugin (anthropics/claude-plugins-official) shows that one plugin command can combine scripts, agents, skills and templates. It lives at `commands/complete-review.md` and opens like this:

```markdown
---
description: Comprehensive review using all plugin components
argument-hint: [file-path]
allowed-tools: Bash(node:*), Read
---

Target file: @$1
```

`argument-hint: [file-path]` signals that the command takes a path, `allowed-tools` lists `Bash(node:*)` and `Read`, and `@$1` references the target file given as the first argument.